An insurance-quote chatbot runs on Claude Platform on AWS. Chasing a failed call, its engineer pastes the `request-id` value into a CloudTrail search and finds nothing useful.

He used the wrong one of two identifiers. Responses from Claude Platform on AWS include both:

- `x-amzn-requestid` is the AWS request ID. It is the primary one and is indexed in CloudTrail, so CloudTrail lookups take this value.
- `request-id` is the Anthropic request ID. It is secondary and belongs in Anthropic support tickets.

The AWS ID is read with the SDK's raw-response accessor, such as `with_raw_response` in Python or `.withRawResponse()` in Java. The engineer updates the chatbot to log both headers, searches CloudTrail with the `x-amzn-requestid` value and keeps the `request-id` value for his ticket to Anthropic.